`end_block_index` points one position past the last cited block, while `start_block_index` points at the first cited block, counting from 0. Both belong to the `search_result_location` citation that the Claude Messages API returns for a `search_result` block, and both index into that block's `content` array. With three text blocks covering authentication, rate limits and error handling, a citation of the rate limits block alone contains these fields:

```json
{
  "cited_text": "Rate Limits: The API allows 1000 requests per hour per key.",
  "start_block_index": 1,
  "end_block_index": 2
}
```

The end value is always greater than the start value.